**`available` tokens and context editing**

An `available` token is the resumption token returned when a Claude API request pauses under Resumable Messages (beta). A request that sends one back while using context editing repeats the edits made earlier. It doesn't make new edits right away: those happen only after a server tool result.

```json
"resumption": { "type": "enabled", "token": "Er0BCkYIBxgC..." }
```

The field above shows how a resuming request carries the token.